**Retrieving a Claude environment with a gcloud access token**

The output of `gcloud auth application-default print-access-token` can serve as the bearer token for fetching one environment, sent as `Authorization: Bearer $(gcloud auth application-default print-access-token)`. On this route the project and the workspace ID are written into the URL path:

```
https://claude.googleapis.com/v1/projects/$ANTHROPIC_GOOGLE_CLOUD_PROJECT/locations/global/workspaces/$ANTHROPIC_GOOGLE_CLOUD_WORKSPACE_ID/invoke/v1/environments/$ENVIRONMENT_ID
```

The example request adds `anthropic-version: 2026-10-21` and `anthropic-beta: managed-agents-2026-04-01` as headers. Such a call is the Google Cloud (Anthropic managed) form of Get Environment, a beta endpoint of the Claude API.